# Self-test: estimating Claude API cost effects

Try each problem before reading its answer. All figures come from Anthropic's tests, priced at list prices.

**1. A 20-issue triage job on Claude Sonnet 5 uses the 5-minute prompt cache. How much does the position of a 25-token status line matter?**

On August 18, 2026, three runs with the line at the front of the system prompt cost $4.12 to $4.47 USD each. Three runs with it at the end of the newest user turn, past the last cache breakpoint, cost $0.55 to $0.61 USD each. The averages, $4.24 USD and $0.59 USD, are about seven times apart.

**2. The same model runs a long triage session. What happens to the cache if top-level effort changes and a tool is added midway?**

Cached tokens get written again. In the August 24, 2026 test, the effort change rewrote 39,000 tokens and the tool rewrote 60,000. Cache reads dropped from 91% of prompt tokens, the no-change figure, to 85%.

**3. Did moving those two edits to a different moment affect accuracy?**

It stayed about the same. With no changes, with mid-session changes, and with changes just after compaction (the summarizing of a long conversation), Claude Sonnet 5 averaged 14.2 of 20 labels. With the changes on the request that triggered compaction, it averaged 14.7.

**4. On Claude Haiku 5.5, the default 150,000-token compaction trigger cost $0.00605 USD per request on October 21, 2026, counted from the request after the first compaction through the last compaction. What would it cost if no prompt paid long context prices?**

Billing every prompt at the prices for prompts up to 100,000 tokens gives $0.00206 USD per request. On that basis, lowering the trigger to 90,000 tokens would save just 12%.